An engineer at a logistics firm has written an MCP server, a separate program connected to Claude Code, and wishes it could speak first. When something happens on its side, he wants a message to land in the session he has open.

The `--channels` flag, which Claude Code 2.1.80 added as a research preview, allows MCP servers to push messages into a session. He turns it on at launch:

```bash
claude --channels
```

Two later releases touched the feature. Version 2.1.81 added a permission relay, through which channel servers that declare the permission capability can forward tool approval prompts to a phone. Version 2.1.83 disabled `AskUserQuestion` and the plan-mode tools when `--channels` is active.